A dive shop's trip-planning assistant has a short core procedure and a heap of extras: a guide to liveaboard itineraries, a small program that totals gear rental, the booking database's schema and a confirmation email template. The developer can't decide which extras to cut from the prompt he sends to `claude-opus-4-6`.

None of them needs cutting under Agent Skills. The core procedure goes in `SKILL.md`, and the extras become Level 3+ content, the bundled files that load as needed. This level holds additional Markdown instructions (the itinerary guide), executable scripts (the rental program) and reference materials such as database schemas, API documentation, templates or examples. Claude accesses these files only when they are referenced, so `SKILL.md` should point to each one. A reference file enters context when it is read. A script runs through bash, and just its output enters context.